**monday.com on trust and agent adoption**

monday.com's team holds that adoption of AI agents depends on trust as much as it does on capability. Its reasoning is that product-market fit depends on user confidence and on users' preparedness to let agents into how work actually gets done. The team names four factors that determine whether agents move beyond pilot programs and into production: governance, permissions, transparency, and reliability.